Restarts of a subtitle-translation service take ten minutes or more, because its developer blocks shutdown until every batch that Claude started has finished. The developer believed that the Claude Messages API demands a final answer for each slow call.

It doesn't. The service uses async tools, where a call gets a `tool_result` with `status: "running"` at once and its outcome in a later `tool_result`. The API never requires such a call to end, so the application can stop work on a conversation mid-call, whether a user cancels or the process shuts down.

One duty remains with the application. If the conversation might be sent again and the batch's real outcome can no longer be delivered, the latest result still says `running`, and Claude might wait for it in vain. In that case the shutdown code adds a `failed` result to `messages` and stops the batch itself.